**Which status page to open**

Ingrid, a platform engineer, supports teams that reach Claude Code through different providers. Three people report rejected requests, and each message points somewhere different. She wonders whether she has three separate problems.

The messages are variants of one error, which means your API provider, gateway, or proxy is limiting requests:

```text
API Error: Request rejected (429) · this may be a temporary capacity issue. If it persists, check https://status.claude.com.
```

The trailing sentence says where to check service health, and Claude Code varies it by provider. Configurations for Amazon Bedrock, Google Cloud's Agent Platform, and Microsoft Foundry name that provider's service status instead of the Anthropic status page. With a custom `ANTHROPIC_BASE_URL`, the sentence names the gateway host. Ingrid tells each team to check the place their own message names.